**Searched the Rust and Java Anthropic SDKs for "token provider" and can't spot the federation option**

*In TypeScript I used `identityTokenProvider` to supply our AWS STS token. What's the counterpart called?*

Rust uses `.identity_token()` and Java uses `IdentityTokenConfig`, and neither name contains "provider". The option that supplies the identity token for Workload Identity Federation to the Claude API has its own name in each SDK:

- TypeScript: `identityTokenProvider`
- Rust: `.identity_token()`
- Java: `IdentityTokenConfig`
- C#: `IdentityTokenProvider`
- PHP: `identityProvider`
- Go: `option.WithFederationTokenProvider()`
- Python: `identity_token_provider`

In every language, you call STS `GetWebIdentityToken` with `https://api.anthropic.com` as the audience and pass the result through that option. The refresh behavior has a condition: where the option takes a token provider, the SDK makes a new STS call on each refresh.